**Q: I'm new to Zoom development and want my Windows app to play its own audio into a session as if it were a microphone. Is there an example I can start from in Anthropic's plugin repos?**

Yes. The partner-built Zoom plugin in Anthropic's knowledge-work-plugins GitHub repository (the `partner-built/zoom-plugin` directory) includes a Windows example for the Zoom Video SDK titled "Send Raw Audio". It gives complete C++ code for sending custom audio into a session through a virtual microphone, meaning a software audio source that stands in for a physical mic. The file is `skills/video-sdk/windows/examples/send-raw-audio.md` inside the plugin. It also points to Zoom's official sample for the same job: `VSDK_sendRawAudio`, found in Zoom's videosdk-windows-rawdata-sample repository at https://github.com/zoom/videosdk-windows-rawdata-sample.